Server-side fallback on a stream (a Claude API beta) reuses the connection's existing stream for the retry and takes back nothing that was delivered. When the refusal lands partway through, three things happen in order: the open block closes, a `fallback` block arrives, and the fallback model continues. That block consists of a `content_block_start` event and a `content_block_stop` event, with no deltas between them. A request with a schema, meaning structured outputs or strict tool use, might get no fallback at this stage.